**Design inspiration files for webpages built with Claude**

Design inspiration files are uploads that convey a person's aesthetic preferences to Claude when it builds a webpage. Two kinds help Claude understand the aesthetic direction: screenshots of portfolios that the person admires, uploaded as PNG images, and UI code snippets taken from designs the person likes. They accompany the files about professional background, such as a resume, as context for a portfolio site.